A market-intelligence dashboard lets analysts request one batch job after another in a long conversation. The eleventh request produces nothing, although several earlier jobs are sitting idle. The product uses Claude Managed Agents (beta) with dynamic workflows, where the agent starts a workflow run for work with many pieces.

By default a session allows 10 runs open at once, and idle runs count. A start at the limit is refused: the agent's tool call gets an error and no run is created. The session reports the refusal with a `workflow_run.error` event carrying `workflow_run_id: null` and `error.type: "max_workflow_runs_error"`. The dashboard can watch for that event and tell the analyst why the job never began. To make room, ask the agent to stop runs that are no longer needed, or wait for a run's `workflow_run.status_ended`. Runs over a session's life have no limit.